**Q: What did the IRC actually build with Claude? An app? A database?**

It built an offline dashboard contained in one file. The International Rescue Committee (IRC) started from a list of 15 core indicators supplied by its Burkina Faso team and used Claude, through Claude Enterprise, to create a customized visualization template rendered as a single HTML file. The resulting offline HTML dashboards cover more than 15 core health and reproductive health indicators. They required no changes to how Ministry of Health facilities collect data, which mattered because national ministries run most of the facilities the IRC supports.